# Decision guide: which Zoom SDK desktop sample to start from

A developer building a desktop app on a Zoom SDK can start from one of three sample repositories. They are named in "SDK Wrappers and GUI Integration", a guide in the partner-built Zoom plugin in Anthropic's knowledge-work-plugins repository, and all three live under the GitHub account tanchunsiong.

**Is the app for Windows, in C#?** Start from `videosdk-windows-dotnet-desktop-framework-quickstart`. The Qt-or-GTK questions below concern Linux.

**Is it a Linux desktop app?** Then the choice is between `videosdk-linux-qt-quickstart` and `videosdk-linux-gtk-quickstart`. The guide's comparison of the two toolkits offers several criteria.

1. *How the app should look.* Qt gives a platform-native look and feel, according to the guide, so it suits that goal. An app meant to follow the GTK theme points to the GTK sample.
2. *Which build system the project uses.* A project on qmake matches Qt, which the guide lists with both CMake and qmake. For GTK only CMake is listed. A CMake project is therefore compatible with either toolkit.
3. *How the toolkit meets C++.* With Qt the code is native C++. With GTK it is still C++, written through GTKmm, the wrapper that exposes GTK to that language.

Difficulty does not settle the question, since the guide rates the learning curve of Qt and of GTK equally, as moderate.

As an illustration, a Linux team with a qmake build that wants a platform-native appearance would pick the Qt quickstart.